Drafting a brief, preparing for a deposition, building a chronology and compiling a privilege log are all handled by a single role-based plugin in Anthropic's "Claude for the legal industry" release. The same plugin takes in new matters, tracks the portfolio, triages subpoenas, and manages demand letters and legal holds. Anthropic named it Litigation Legal.